An experiment built around Claude Sonnet 4 or Claude Opus 4 faced a problem on June 15, 2026: the two models were retired, and the Claude API began returning an error for all requests to them. The general advice was to upgrade to Claude Sonnet 4.6 or Claude Opus 4.8 respectively. Researchers who wanted to keep working with the retired models could instead ask for ongoing access through the External Researcher Access Program.